**A stuck flag in a car-restoration helper**

Hobbyists rebuild engines over weeks with a chat helper that condenses older turns behind the scenes. After one attempt came back with no summary, the helper never tried again, because its "busy" marker was cleared only on success.

The helper uses background compaction (beta on select models, header `compact-2026-09-04`), which allows one compaction request at a time: no new one starts until the current one is swapped in or has failed. A response without a compaction block counts as failed, so nothing is pending afterward. Clear the marker in both cases:

```python
if pending is not None and pending.done():
    summary = pending.result()
    if summary.stop_reason == "compaction":
        history[:sent] = [{"role": "assistant", "content": summary.content}]
    pending = None
```

In this Python code, `pending` is the request's `Future` and `sent` counts the messages it held. Once `pending` is `None`, a new compaction request can go out.